# How to open a Claude Code pane with a resettable counter

In Claude Code, a pane is an area that a mod (a plugin with JavaScript hooks) fills with its own content. A wide fullscreen terminal shows it as a sidebar next to the transcript, and any other layout shows it as a framed region above the prompt. When more than one pane is open, each has a tab labeled with its title.

1. Choose an `id` and call `$.ui.open` with it. This call makes the pane appear, but it draws no content.
2. Register a `ui.render` hook filtered on `{ component: 'Pane' }`. The filter matches every pane, so compare `e.requestId` with your `id`. For panes, that field holds the `id` used at opening, alongside the general fields `e.component` (the site), `e.surface` (the drawing app), and `e.props` (the site's data).
3. Clear saved state with `$.store.delete`. The `$.store` key-value store persists between sessions on your machine, so a counter saved under `count` survives restarts. The mod clears it by calling `$.store.delete('count')`.

```javascript
let count = 0

export function register(on) {
  on('session.start', async ($, e, next) => {
    await $.command.register({ name: 'hello-tabs', description: 'Open the hello-tabs pane' })
    const saved = await $.store.get('count')
    if (typeof saved === 'number') count = saved
    return next(e)
  })

  on('command.run', { command: 'hello-tabs' }, async ($) => {
    await $.ui.open({ id: 'hello-tabs', title: 'Hello tabs', focus: true })
    return {}
  })

  on('ui.render', { component: 'Pane' }, async ($, e, next) => {
    if (e.requestId !== 'hello-tabs') return next(e)
    const { Box, Text, Button } = $.ui.resolve(e)
    return Box({
      flexDirection: 'row',
      columnGap: 2,
      children: [
        Text({ children: ['Count: ' + count] }),
        Button({
          key: 'reset',
          label: 'Reset',
          hotkey: 'r',
          onPress: async () => {
            count = 0
            $.ui.invalidate('ui.render')
            await $.store.delete('count')
          },
        }),
      ],
    })
  })
}
```

The button zeroes the variable, requests a redraw, and removes the stored value, so the next session starts from zero.